**Status signals in the road trip planner quickstart**

The road trip planner quickstart in anthropics/claude-quickstarts reads several Claude Managed Agents stream events as status signals. Thinking starts drive the activity line. `span.model_request_*` events drive the working state and the token stats. `agent.thread_message_sent`, emitted when the planner agent sends its draft to the reviewer agent, flips the activity line to "waiting on Plan reviewer..." until the reply lands. `session.error` distinguishes a retry in progress from a dead turn.